**The core rule for XML tags in a Claude prompt**

XML tags, the angle-bracket labels that structure a prompt for Claude, follow one core rule with two halves. First, wrap each part of the prompt in its own tag. Second, name that tag for what's inside it. On Claude Platform, a prompt made of instructions, an old returns policy and a new returns policy would therefore use three tags: `<instructions>`, `<old_policy>` and `<new_policy>`.